An accounting agent has many functions, and its developer turned on exact argument checking for all of them. Requests now return `Schema is too complex for compilation.`

That checking is strict tool use (`strict: true`), part of structured outputs on the Claude API. When a request returns this error or hits the complexity limits, three strategies apply, in order:

1. Mark only critical tools as strict. Posting a payment qualifies because a schema violation causes real problems, while simpler tools can rely on Claude's natural adherence.
2. Flatten nested structures where possible. Deeply nested objects with optional fields compound the complexity.
3. Split the strict tools across separate requests or subagents.

On Claude 5.5 and earlier models, reducing optional parameters is an additional step. If a valid schema keeps failing, the developer can contact Anthropic support and include the schema definition.